**Sampling With Tools: what SEP-1577 set aside for later**

In the Model Context Protocol (MCP), sampling is the mechanism by which a server asks the client to run a model request through `sampling/createMessage`. SEP-1577, "Sampling With Tools", is a Standards Track proposal created on 2025-09-30 that added `tools` and `toolChoice` to that method. It has Final status and is kept as a historical record, so later protocol changes are not reflected in it and the current specification is authoritative.

The proposal named several follow-ups that were out of its scope but that it took care not to preclude: streaming, cache friendliness, agentic loops run by the client over server tools, clients exposing tools to servers, and simpler structured outputs.

Streaming was deferred with a reason. The SEP noted that it could be important for longer-running use cases or when latency matters, but that it would work better alongside streaming support in MCP tools. One suggested implementation used notifications carrying a payload, possibly with a new method named `sampling/createMessageStreamed`. Results would then need delta types, similar to those in the streaming APIs of the Claude API and the OpenAI API. None of this was part of the SEP itself.

A separate idea changed who offers tools to whom. If a client could expose tools that a server lists and calls, the client could forward other servers' tools, maybe with namespacing, and the server could use them in its tool loop. The client and server roles would lose weight in favour of a more peer-to-peer relationship, in which a client could also ask a server for sampling. That symmetry would hold at the protocol layer only. The transport layer would remain directional: with HTTP transport, the direction of POST requests still matters.